**I'm writing an on-call cheat sheet for our Claude Enterprise MCP tunnel. Do setup failures like 503 or 400 all need a fresh token?**

They don't. These four failures of the setup component each have their own fix:

| Status or message | Action |
| --- | --- |
| 503 | Run setup again later, keeping the same token. |
| `it has no credential` | Run setup with a new token. |
| 400 for a disabled or revoked customer-managed encryption key | Have the key turned on again, then run setup again. |
| 400 for your organization's configuration | Contact your Anthropic account team. |

Of these four, only `it has no credential` calls for a new setup token. A 400 can have different causes, so your on-call engineer should read the full message logged with `init failed` before acting.